The fhir-developer-skill in Anthropic's anthropics/healthcare repository lists the required fields of seven FHIR R4 resources. Observation requires `status` and `code`. Encounter requires `status` and `class`. Condition requires only `subject`, with `code` and `clinicalStatus` optional. MedicationRequest requires `status`, `intent`, `medication[x]` and `subject`. Bundle requires `type`. Patient and Medication have no required fields at all, so every field on them is optional.